Every time anyone adjusts sharing on a roadmap artifact, Yuki's script announces "agent granted access," even though the same Claude agent has had access for weeks. The script fires whenever `read_agent_ids` is non-empty.

In the Compliance API feed (GET `/v1/compliance/activities`), a `claude_artifact_sharing_updated` activity lists Claude agents by `cagt_…` identifier. `read_agent_ids` holds agents whose channel has view access after the change, and `write_agent_ids` those with edit access. Both reflect standing grants, so they are populated on every sharing update for an artifact shared with agents, not only when an agent grant changed. They are empty when there are none.

`previous_read_agent_ids` and `previous_write_agent_ids` give the earlier state, so a set difference in Python isolates real additions:

```python
new_view = set(a.get("read_agent_ids", [])) - set(a.get("previous_read_agent_ids", []))
new_edit = set(a.get("write_agent_ids", [])) - set(a.get("previous_write_agent_ids", []))
```

Here `a` is one activity.